**Summaries built only from Slack history**

The messages already posted in a Slack channel or thread are all that Claude reads to write a recap. For that reason, no admin has to add a connection to the channel before you ask @Claude what you missed. This holds for the catch-up use case of Claude Tag, which you can use in any channel Claude is in with zero connections set up.